**Q: A coworker sent me a Claude artifact with a form to fill in. Who sees what I type? I assumed my entries are always mine.**

That depends on how it was built. Artifact storage comes in two kinds. With personal storage, each person keeps their own private data; in a journal artifact, for example, your entries are visible only to you. With shared storage, everyone sees and works with the same data, like scores on a game leaderboard.

The person who builds the artifact decides which data uses which kind, so check whether it uses shared storage before entering anything sensitive. Artifact storage is available on Pro, Max, Ultra, Team, and Enterprise plans, on Claude on the web and Claude Desktop.